**Operations note: risk detection behavior that looks like a bug on self-hosted Managed Agents**

Risk detection reviews agent sessions on a self-hosted Claude Managed Agents server, flags risky ones, sends email, and can pause agents. Several of its behaviors surprise new operators, so check this list before opening an incident.

**A resumed agent pauses again.** Resuming an agent doesn't exempt it from the automatic pause rule. While it continues to meet that rule, the following check can pause it.

**The page doesn't say which sessions were skipped.** It shows a count, for example **Last checked 6 of 9 sessions**. Session names are in server log lines containing `session left out`, `session not reviewed`, `no usable reply`, or `call failed`. Oversized sessions are left out, as are sessions affected by a check reaching a limit. Treat a widening gap as a sign that model access might be lost.

**One cause has two labels.** If the server's setup stops a check, as it does when `inference.provider` is `gateway`, the page says "Last check couldn't start". Once an earlier check has completed, it says **Failed** instead, and a tooltip can attribute it to the setup. The server log has the reason either way.

**A flag doesn't always mean an email.** A daily check must find new high-risk sessions. Failed checks and checks that hit the spend limit send none, and a daily check failed by a restart delays the email until the next daily check. Findings from daily checks made without `mail` settings are never sent, and a dismissed session needs a new flag from a later review.

Two email problems do need action. For a message that was due, send a test email and search the log for `refused some addresses` and `risk detection email`. For messages lacking a console link, set `console.url` and apply the change.